**Finding the files that a Claude Managed Agents run produced**

After an agent writes a deliverable such as a report, the application needs a way to locate it. In Claude Managed Agents the client lists a session's output files by scoping a file listing to that session's ID:

```
files.list({scope_id: session.id, ...})
```

Here `session.id` identifies the run, and other arguments are elided. On the agent's side, these artifacts land in the directory `/mnt/session/outputs/`.